A server-monitoring company ships a desktop dashboard, a command-line tool that admins often run on remote machines, and a phone app. All three should accept a Claude login, and the developer needs to know where the browser should land after approval.

In Sign in with Claude (beta), that destination is the redirect URI, and the kind of app determines it, so that the sign-in completes on the device that started it.

The desktop dashboard and the CLI can use a local redirect URI. When the CLI runs over SSH, have the admin forward that URI's port.

The mobile app can use an HTTPS redirect URI of its own that opens the app. That URI might open in a browser instead. For that case, the server at the URI should discard the one-time code and redirect to an error page.